# Scripting the end of EFS onboarding on Amazon Bedrock in Bash

A platform that onboards many end customers to Enterprise Frontier Safeguards (EFS), which keeps retained Claude prompts and responses in customer-controlled storage, can script the final two steps. The script assumes that the end customer's Bedrock project exists, is linked to their approved user profile, and has its ID in `PROJECT_ID`.

```bash
saved=false
for attempt in 1 2 3 4 5; do
  if aws bedrock put-project-data-retention-storage \
    --project-identifier "$PROJECT_ID" \
    --model-provider anthropic \
    --storage-destination customer_managed \
    --storage-configuration "kmsKeyArn=arn:aws:kms:us-east-1:111122223333:key/1234abcd-12ab-34cd-56ef-1234567890ab,s3BucketArn=arn:aws:s3:::amzn-s3-demo-bucket,s3BucketOwner=111122223333" \
    --region us-east-1; then
    saved=true
    break
  fi
  sleep 180
done

[ "$saved" = true ] || exit 1

aws bedrock put-trusted-access-program-project-enrollment \
  --program-identifier anthropic-efs \
  --project-identifier "$PROJECT_ID" \
  --opt-in enabled \
  --region us-east-1
```

The first command records three values: the key's ARN, the bucket's ARN and the ID of the account that owns the bucket. It runs once per project, since EFS storage is saved on projects and not on the platform's AWS account.

The loop exists for `ConflictException`, which AWS returns while Anthropic's approval hasn't reached it yet. Trying again in a few minutes is the remedy. Five attempts three minutes apart is this script's own choice. The loop repeats on any failure, so read the printed error if it gives up.

Enrollment comes second and runs only after storage is saved. It turns on EFS for that one project.

Two duties remain outside the script. The platform tracks each end customer's approval status, and it uses Anthropic's newest eligibility list (the list of customers who qualify for EFS) for each new end customer.